# Briefing: the three models behind a Claude Security scan on a cloud provider

**Who this concerns:** teams that run the Claude Security Plugin's GitHub Action, a vulnerability scanner for pull requests and whole repositories, through a cloud provider account instead of a Claude API key.

**The requirement.** The account must serve three models, each with its own job.

- **Claude Fable 5.2** runs the scan, unless the `model` input names another model. A team that wants to begin without Fable sets `model:` to the same value as `default_opus_model`.
- **Claude Sonnet 5**, named in `default_sonnet_model`, runs supporting steps. It also runs auto mode's classifier, the component that checks the scan's commands. The classifier needs Sonnet 5 even when `default_sonnet_model` names a 5.5 model.
- **Claude Opus 4.8**, named in `default_opus_model`, is the fallback in a Fable scan, and that includes the classifier. If the input is absent, the classifier falls back to an Opus model. Behind a model gateway, the input takes the gateway's own name for Claude Opus 4.8.

**What this means on Google Cloud's Agent Platform.** All three models have to be enabled in Model Garden, in the region given as `vertex_region`. Regional endpoints serve only older models. Fable has two prior steps: accepting Google's Advanced AI Safety Addendum and enabling prompt-response sharing with Anthropic.

The choice of project matters too, because the job's role can call every model and endpoint in it. That project needs five `.googleapis.com` APIs enabled: `iam`, `cloudresourcemanager`, `iamcredentials`, `sts` and `aiplatform`.